`created_at`, `archived_at` and `display_color` are read-only String attributes of the `anthropic_beta_workspace` data source in the Anthropic Terraform provider. `created_at` is an RFC 3339 datetime string for when the Workspace was created. `archived_at` uses the same format for when it was archived, and it is `null` if the Workspace is not archived. `display_color` is the hex color code that represents the Workspace in the Anthropic Console.